**Which effort levels each model supports in Claude Code**

Effort levels, which control how much a model reasons, vary by model in Claude Code. Fable models offer five: `low`, `medium`, `high`, `xhigh` and `max`. The same five are available on Opus 4.7 and later, Sonnet 5 and later, and Haiku 5.5. Opus 4.6 and Sonnet 4.6 offer four, namely `low`, `medium`, `high` and `max`, with no `xhigh`. Any model outside these groups does not support effort.